A producer at an events company has just won a conference job. She has to set it up, break it into pieces of work, put colleagues on it and later watch how much of the allowance has been used. She asks whether that setup can be done from Claude.

The Harvest plugin for Claude lists eight project and task tools:

```
create_project
create_task
add_task_to_project
assign_user_to_project
get_project_budget
list_projects
list_tasks
list_project_assignments
```

By name, the first four make or change records: creating a project, creating a task, attaching a task to a project and assigning a person to it. The other four read records, covering a project's budget, projects, tasks and project assignments. The plugin only sees or changes what the producer's Harvest role and permissions allow.